**Question:** In web fetch's `url_sources`, I wrote `"tools": ["lookup_article"]` for an `only` filter. Are plain strings what it expects?

**Answer:** No, each entry is an object. On the web fetch tool `web_fetch_20250910` in the Claude API beta Messages endpoint, `url_sources` selects which sources contribute fetchable URLs, and the `tools` list of an `only` or `except` filter holds entries shaped `{"type": "tool_reference", "name": "<tool name>"}`. The names come from the request's `tools[]`. Use client tool names under `client_tool_results` and server tool names under `server_tool_results`. If `lookup_article` is a client tool in your `tools[]`, write:

```json
{
  "type": "web_fetch_20250910",
  "name": "web_fetch",
  "url_sources": {
    "client_tool_results": {
      "type": "only",
      "tools": [{"type": "tool_reference", "name": "lookup_article"}]
    }
  }
}
```